**Comparison: `DocumentRetrieveResponse` and `DocumentMetadataResponse`**

The Claude Compliance API describes a project document with two different objects. `DocumentRetrieveResponse` holds project document information together with the text. `DocumentMetadataResponse` belongs to `GET /v1/compliance/apps/projects/documents/{document_id}/metadata`, which returns metadata only; the text comes from the sibling endpoint without `/metadata`.

| Field | `DocumentRetrieveResponse` | `DocumentMetadataResponse` |
|---|---|---|
| `id` | yes | yes |
| `created_at` | yes | yes |
| `filename` | yes | yes |
| `user` | yes | yes |
| `content` | yes | no |
| `claude_project_id` | no | yes |
| `md5` | no | yes |
| `mime_type` | no | yes |
| `size_bytes` | no | yes |

Four fields are common to both objects. The `id` is the project document identifier, given as a tagged ID. The `created_at` value is the creation timestamp in date-time format, and `filename` is the document's filename. The `user` field describes the person who created the document, with an `id` (also a tagged ID) and an `email_address`. In either object `user` is null when the creator's account has been deleted, or when the creator is no longer a member of an organization the key may read.

Only the retrieve object carries `content`, the document's text. The metadata object has four fields of its own. It names the project the document belongs to in `claude_project_id`, and it gives a hash of the content in `md5`. Its `mime_type` is always `"text/plain"`, since the content is always plain text, and `size_bytes` counts the bytes of the content when encoded as UTF-8.